**Setting up alerts on the KMS key Claude uses. Which events deserve a page?**

*On-call engineer. I don't want to wake people for nothing.*

Alert on two events: the key being disabled and the key being deleted. With customer-managed encryption keys (CMEK), Anthropic uses your AWS KMS, Google Cloud KMS, or Azure Key Vault key to encrypt certain data at rest, and either event cuts Anthropic off from the data under that key. After a disable, Anthropic loses the ability to decrypt that data within about an hour. Deletion is the more severe case, because Anthropic can't recover the protected data once the key is gone. An attached key also can't be replaced, so attaching a new one is not a way out.